Legal Soft is a micro1 customer that Anthropic's micro1 case study uses to show the scalability of micro1's Claude-powered interviewing platform. After implementing micro1, Legal Soft reduced its interviewing team from 33 people to 12, which amounted to 64% less staff time, while maintaining 10,000 candidate screenings a month. The efficiency improved its EBITDA margins (earnings before interest, taxes, depreciation and amortization) by 30% and saved over $400,000 annually in recruitment costs.